**Which `stop_reason` values do I need to handle after a summary request with server-side compaction on the Claude API, and what do I do for each?**

Three branches cover this beta feature (header `compact-2026-09-04`), which returns a summary of the conversation in a compaction block:

| `stop_reason` | What to do |
|---|---|
| `"compaction"` | Use the block. |
| `"max_tokens"` | The summary was cut off. Send the summary request again with a larger `max_tokens`. |
| Anything else | Leave the conversation as it is, and ask for a summary again after the next response. |

Only the first branch changes your message history. In the other two, the old messages stay until a usable block arrives. If the same reason comes back a second time, Anthropic's documentation lists what to do for each one.